Halfway through an afternoon of cleaning up analysis scripts, a data analyst named Wen has edited several files and wants to save the work as a snapshot. Choosing what to stage and wording a message feels like an interruption.

With the Commit Commands plugin from the Claude marketplace, Wen types one thing:

```
/commit
```

That command does two jobs. It stages the changes automatically, staging being git's step of marking edits for inclusion in the next commit, and then it creates the commit with an AI-generated message. The command stops at the commit. Pushing the work and opening a pull request belong to a different command in the same plugin, `/commit-push-pr`.